Jason Clinton, Anthropic's Deputy CISO, reported in his July 21, 2026 article "How Anthropic secures its AI-native software development lifecycle" that Anthropic's software engineers on average shipped 8x as much code per quarter as they did from 2021 to 2025. He wrote that reviews, monitoring and other security processes needed to scale alongside the faster pace. Otherwise, in his words, "it becomes a formula for bottlenecks (Amdahl's Law)."